**Q: I've led engineering teams for years and seen plenty of aggressive deadlines. What does DoorDash say it learns from telling people to deliver several times faster with AI?**

DoorDash co-founder and CTO Andy Fang said the constraint exposes where people struggle. In an Office Hours conversation with Boris Cherny, creator of Claude Code at Anthropic, he described challenging the team to finish projects in 3 to 5x less time. Setting those kinds of constraints, he said, is "pretty eye opening" about the types of challenges people run into. Fang said a lot of it concerns how people use coding agents and how they use standardized skills. The purpose of those shared skills, in his account, is to let everyone get the learnings of the most prolific people.